**We're on Enterprise. Claude in our Slack channel is happily doing other work, but it refuses anything involving my personal connectors and mentions Opus 5. Is it half broken?**

It's behaving as expected. On the Enterprise plan, admins can turn a model off for the whole organization, and yours has done that with Claude Opus 5. While Claude Opus 5 is off, Claude Tag declines tasks that need your personal connectors, meaning the connectors on your own claude.ai account. It tells you that your Claude organization has turned off Claude Opus 5, which it needs in order to use those connectors in Slack. Other work in the channel carries on, which is why only the personal-connector requests are being declined.